An IT administrator at a 200-person firm saw employees building custom setups for Claude and asked where they were stored and whether she could distribute and manage them centrally. When Anthropic announced plugin support in Cowork, plugins (bundles of skills, connectors, slash commands, and sub-agents) were saved locally to the user's machine. A plugin that an employee built or installed therefore sat on that employee's computer. Anthropic said at the time that better support for org-wide sharing and management was coming "in the weeks ahead," and it gave support for private plugin marketplaces as an example. At the announcement, then, the administrator was dealing with local storage, and the improved organization-wide features were a stated plan.